**A timer that pings the API during long simulations**

A climate-modeling group has a Claude Opus 5.6 agent that edits simulation code and then launches a validation run. The runs are slow. By the time results come back, the agent's cached prompt has expired. A graduate student wrote a background timer that sends filler requests during each run in hopes of keeping the cache alive, and the timer has become one more thing to maintain.

On the Claude API, this symptom has a recommended pattern. When the prompt cache expires while a Claude Opus 5.6 agent is running long commands or tests, the application should use the 1-hour cache. The group switches the agent's requests to the 1-hour cache, then checks whether its validation runs finish within that hour before deciding to delete the timer.